**Q: With AI agents doing the work, a million-line language migration is basically free now, right? No need to make a business case?**

No, a justifiable business case is still needed, according to Anthropic's July 16, 2026 guide to code migrations with Claude Code. Million-line migrations no longer cost $3 to $4 million in engineering resources over a four-year project, but the guide says they still cost tens to hundreds of thousands of dollars or more to execute. What has changed is how strong the case must be. It no longer has to be existential: a year of memory-bug patches in the changelog, or one chronic bottleneck, can now justify a migration.